**Every Claude API call suddenly returns a 400, and our request code hasn't changed. The message begins "You have reached your specified workspace API usage limits". Malformed request?**

Your request isn't malformed. Usage hit a spend limit that someone in your organization configured, here on a workspace. Self-set spend limits surface as HTTP 400 with the error type `invalid_request_error`. The organization-level version of the message starts with `You have reached your specified API usage limits`, without the word "workspace".

Read the rest of the message, since it states when access resumes. To get going sooner, raise the limit or remove it. One exception applies: limits on the Claude Code workspace are checked separately, and Claude Code requests over that limit can get a 429 with a `retry-after` header instead.